**Choosing among models that all pass the eval**

Once each candidate model meets the minimum score you require (the accuracy floor), the choice turns on price. Take what it cost to send one model through every eval case, then divide by how many answers it got right. The first amount is the run cost, and the result of the division is the cost per completed task. That is the measure Claude Academy's Introduction to Evals course tells you to compare at this point.